**Which Python package covers which spreadsheet task**

Building or editing an Excel file that has formulas and formatting is handled, in the Excel demo agent of anthropics/claude-agent-sdk-demos, by the `openpyxl` package. Analyzing and manipulating data falls to a second package, `pandas`. Both are installed in the agent's Python virtual environment, which is the `.venv` directory inside the `excel-demo/agent` folder.